The waiting period on an AWS KMS key deletion decides whether a customer-owned Amazon S3 bucket in Enterprise Frontier Safeguards (EFS, in beta) stays readable. It lasts 7 to 30 days, depending on the length chosen when the deletion was scheduled. Within that period, you undo the deletion in two steps. First cancel it, and then enable the key, since AWS leaves a key disabled after the cancellation. When the period ends without a cancellation, AWS KMS deletes the key, and the data it encrypted can't be read by anyone.